# Tempting shortcuts in connector sign-up, and what to do instead

Each shortcut below looks harmless in an authorization server that lets people sign up with Claude (a Beta Service) while adding a connector.

**One fixed session slot for Claude's request.** Two open tabs would mix. Validate the request like any authorization request, save it with the current time in the browser session under a new random value, and carry that value through your pages. If login resets the session, bring the saved request along.

**Asking for `offline_access` just in case.** A new connector sign-in with it in `scope` can end your product's refresh token for that person. Request refresh tokens when the person signs in from your product.

**Searching by email first.** Look for the account by `sub`, the person's identifier, and only then by email address. A matching address can require a login first. With no match, present your privacy policy and your own terms before creating the account, and keep any sign-up steps short and in the same browser session, since Claude's request lasts 30 minutes.

**Trusting whoever is logged in when the form arrives.** An emailed sign-in link is one way to trick a browser into the wrong account. Include the displayed account's ID in the form on the permission screen (where the person allows access), and proceed only if it matches the session's account. Otherwise show the login page, or redisplay the screen for the logged-in account.

**A plain link as the allow button.** Use a `POST` form under cross-site request forgery (CSRF) protection with a session-tied token, and stop other sites from framing the screen.

**Any redirect status after the form.** Choose 302 or 303, because 307 sends the form's contents to the client.